Halfway through studying for a citizenship exam, Andrei had a helpful diagram from Claude of how a bill becomes law. A row of buttons sat along its bottom edge. He avoided them, afraid that a click would wipe out the picture he was still learning from.

Clicking is safe for the original. Buttons at the bottom of an inline visual, the kind of diagram or chart that Claude draws within a chat answer, send a follow-up. After Andrei clicks one, a new visual appears below. The first stays where it was, so he can scroll between the two and compare them. What he notices in the first visual can shape the follow-up questions for what he learns next.

Inline visuals work on claude.ai on the web and in the Claude desktop apps, on all plans while in beta, and are not on mobile yet.